**Q: An `agent.custom_tool_use` event just arrived on my Claude Managed Agents stream. What should I verify, and how do I tie my answer back to that call?**

Check the event type, the tool's `event.name`, and that `event.evaluated_permission` is `'allow'`. Calls evaluated as `ask` or `deny` are handled differently and don't belong in this branch. Run the call with `event.input` and your host's credentials, then reply with `custom_tool_use_id` set to `event.id`. In TypeScript, with `linear` as your own authenticated client:

```ts
for await (const event of stream) {
  if (event.type === 'agent.custom_tool_use' && event.name === 'linear_graphql' && event.evaluated_permission === 'allow') {
    const result = await linear.request(event.input.query, event.input.vars)
    await client.beta.sessions.events.send(session.id, {
      events: [{
        type: 'user.custom_tool_result',
        custom_tool_use_id: event.id,
        content: [{ type: 'text', text: JSON.stringify(result) }],
      }],
    })
  }
}
```

The result travels as a `text` block, which is why it's serialized with `JSON.stringify`.